A developer maintaining a newsroom headline suggester wants each Claude call's HTTP status and headers shown on an operations dashboard. He is considering a small proxy to capture them. The Anthropic Java SDK offers raw response access for this purpose: prefixing any HTTP method call with `withRawResponse()` exposes the headers, the status code and the raw response body.

```java
import com.anthropic.core.http.Headers;
import com.anthropic.core.http.HttpResponseFor;

MessageCreateParams params = MessageCreateParams.builder()
    .maxTokens(1024L)
    .addUserMessage("Hello, Claude")
    .model(Model.CLAUDE_OPUS_5_6)
    .build();

HttpResponseFor<Message> message = client.messages().withRawResponse().create(params);

int statusCode = message.statusCode();
Headers headers = message.headers();
```

Here `client` is an `AnthropicClient`. The call returns an `HttpResponseFor<Message>` wrapper. Its `statusCode()` method gives an `int`, and `headers()` gives a `Headers` object. Both `HttpResponseFor` and `Headers` are imported from the `com.anthropic.core.http` package.